**Markdown file or `report.html` for reviewing eval inputs? Using the Claude API skill's build-eval flow.**

It depends on the shape your cases are in. If they already match the results row shape that the build-eval workflow uses for its runner output, run the report builder on them and hand the reviewer the resulting `report.html`. If they don't, the default is a markdown file: a table of the cases, then one section per case with its input text in a fenced block. One thing outranks both options. When the owner of the Claude-powered app already has a viewer, notebook or markdown convention for reading prompts and transcripts, put the inputs there.